# Decision guide: when work has to happen outside the Agent SDK sandbox

The TypeScript Agent SDK sandboxes commands when the `sandbox` option of `query()` has `enabled: true`. Four settings let activity get past that boundary, and they differ in who makes the choice.

**You know in advance which commands can't be sandboxed.** List them in `excludedCommands`, a string array that is empty by default. An entry such as `'docker *'` names commands that bypass sandbox restrictions. They run unsandboxed automatically, and the model takes no part in the decision.

**The need shows up case by case.** Leave `allowUnsandboxedCommands` at its default of `true`. The model can then ask to leave the sandbox by setting `dangerouslyDisableSandbox` in its tool input, and the request falls back to the permissions system. Use `false` if the model shouldn't have that option.

**The sandbox may not start on some machines.** `failIfUnavailable` governs this case. At the default, `true`, the session stops at startup when an enabled sandbox fails its startup check. With `false`, execution falls back to unsandboxed mode and a warning goes to stderr.

**A sandboxed process needs a local service on macOS.** Add the socket path to `network.allowUnixSockets`, a macOS-only list that starts empty. Sockets can lead to system services that reach outside the sandbox. Allowing `/var/run/docker.sock` effectively gives full host system access through the Docker API and bypasses sandbox isolation, so include only sockets that are strictly necessary.

A configuration that exempts Docker commands and denies the model the ability to request more exits:

```typescript
sandbox: {
  enabled: true,
  excludedCommands: ["docker *"],
  allowUnsandboxedCommands: false
}
```